**Finding changes to inference data residency settings**

A change to an organization's inference data residency settings is logged in Anthropic's Compliance API feed with before and after values. The value just before the change sits in `previous_value` and the value just after it in `current_value`; both are optional strings that can be null. A `type` of `"allowed_inference_geos"`, `"default_inference_geo"` or `"unspecified"` says which setting an entry describes. These entries make up the optional `updates` array of the `org_data_residency_updated` activity.

```
GET /v1/compliance/activities?activity_types[]=org_data_residency_updated
```